**Q: I assumed the Claude Code status line was purely cosmetic, so folder trust shouldn't matter. Why is it empty in a project I just opened?**

It does matter, because the `statusLine` setting executes a shell command:

```json
{
  "statusLine": {
    "type": "command",
    "command": "~/.claude/statusline.sh"
  }
}
```

For that reason, Claude Code applies the same workspace trust rule to it as to hooks in settings files. The status line stays blank until you accept the workspace trust dialog. You don't have to accept it for that exact folder: accepting it for the folder works, and so does accepting it for a parent directory whose trust extends to that folder.